Price and scope are the two things a business owner checks before sending a proposal to a customer, according to the premise behind one of Anthropic's skill files. A review message written for that owner is therefore organized around those two checks. The file that sets this out is the output template of the proposal-builder skill, which belongs to the Small Business plugin in the anthropics/knowledge-work-plugins repository on GitHub.